**Did the holiday slowdown start early?**

A water utility's operations digest reports weekly connector reads and writes from Cowork. In mid-December 2026 both numbers drop, and the developer drafts a note blaming staff leave. The utility runs Cowork sessions in the cloud, in Anthropic-managed environments instead of on users' machines.

The digest takes `read_call_count` and `write_call_count` from connector usage in the Claude Enterprise Analytics API. For organizations with cloud sessions, both can fall on December 14, 2026, because some calls move to `unclassified_call_count`. That third field can rise on the same date with no change in use, since for earlier dates it leaves out most connector use in cloud sessions.

Earlier dates are not restated, and totals from before and after December 14 should not be compared. The digest should suppress its week-over-week change across that date, show `unclassified_call_count` beside reads and writes, and start a new baseline there.